# On-call handoff: local session export, open items

This note covers our Compliance API export of local sessions (sessions that run on users' machines) across three linked organizations, A, B and C.

**Organization B transcripts are paused.** Every messages call for B returns the 503 "Captured content is temporarily unavailable. Try again shortly." That body is usually transient, but B uses a customer-managed encryption key, and the messages endpoint gives the same body for each page with content the key cannot decrypt. A disabled, revoked, destroyed or unreachable key are examples. B's key shows as disabled in its key management service, and the error will continue until the key is usable.

**What keeps running.** A's and C's transcripts are not affected, and session metadata is available for all three, B included. Leave those jobs on.

**No ticket for B yet.** The key case goes to our Anthropic representative only when the 503 continues while the key is usable.

**One session in C was skipped.** Its messages call returned the retention overrides 503, the body ending in `Try again later.` The exporter recorded the session ID, moved on and completed the other sessions. The next run retries it, starting its messages walk over without `page`.

**When to escalate.** If C's session fails the same way across runs, contact the Anthropic representative and attach the `request-id` response header from the failed call. The same goes for any other local session 503 that recurs from run to run, apart from B while its key is unusable. For a suspected service-wide incident, look at status.anthropic.com.